**The `refresh` block of a new MCP OAuth vault credential**

`refresh` is the part of a new MCP OAuth credential that holds token refresh details in Claude Managed Agents vaults (beta). In the Anthropic Java SDK its value is a `BetaManagedAgentsMcpOAuthRefreshParams`, built from `tokenEndpoint`, `clientId`, `scope`, `refreshToken` and `clientSecretPostTokenEndpointAuth`. When a credential has several scopes, `scope` takes them as a single string with a space between names. The result is passed to `.refresh(...)` on `BetaManagedAgentsMcpOAuthCreateParams.builder()`.

```java
var refresh = BetaManagedAgentsMcpOAuthRefreshParams.builder()
    .tokenEndpoint("https://slack.com/api/oauth.v2.access")
    .clientId("1234567890.0987654321")
    .scope("channels:read chat:write")
    .refreshToken("xoxe-1-...")
    .clientSecretPostTokenEndpointAuth("abc123...")
    .build();
```